**Tool calls that may need more than 60 seconds during a tunnel change**

Sixty seconds is the most that an open call gets when an edit rolls out to a running Claude Enterprise MCP tunnel and its tunnel client shuts down. Throughout that shutdown, the client accepts nothing new. The rollout is designed to keep interrupted calls to a minimum, but some calls may run past the window. If you deploy with Helm and want a longer allowance, look at the Helm upgrade options, which also deal with the case where the chart digest has been lost.